Whether a predictor failed to fold an antibody or failed to dock it can be judged by comparing chain confidence with interface confidence. For the anti-PD-L1 single-chain Fvs that were missed, binder pLDDT in fast ESMFold2 was 0.86–0.89, close to the 0.89–0.91 of the recognised Fvs, though this chain average mostly reflects framework β-sheet and says nothing about the loops. KN035 came lower (0.77–0.79; 0.50–0.64 on Protenix). Interface scores stayed weak, with ipSAE at most 0.28 and best-seed ipTM from 0.19 to 0.69. Anthropic's Binder Gauntlet back-tests read this pattern as resembling docking misses rather than folding misses.